**Upgrading the main model breaks the save**

A logistics startup moved its route-planning agent to a more capable model while keeping the same model for mid-task guidance. Saving the agent now fails with a 400 validation error.

Claude Managed Agents (beta) checks the pairing between an agent's model and its advisor, the model its primary thread consults mid-turn. The advisor must reach a minimum capability level, and the agent's model must not be more capable than the advisor. Equally capable models may pair. The advisor tool's model compatibility table defines the valid combinations, so the fix is to pick one from it.

The check happens at three points:

1. Saving the agent: an invalid pairing returns a 400.
2. Creating a session: a 400 again.
3. Starting each consultation: if the pairing is no longer valid, that consultation fails and the session carries on.

Advisor models aren't available on Amazon Bedrock.